A customer with jobs or sub-customers beneath it produces two rows in the QuickBooks sales-by-customer summary, and the two hold the same figure. One is the parent's summary row and the other is a separate total row, and both make it into the top-customer list built into that report. Double-counting can therefore survive even after revenue has been narrowed to QuickBooks alone. This warning appears in business-pulse, a skill in Anthropic's Small Business plugin.